Mei's company reaches Claude through Amazon Bedrock with AWS sign-in (IAM Identity Center), and she wants Claude to work on code that lives on her Linux cloud workstation. She uses an SSH remote session in Claude Desktop on third-party (3P), where Claude Code runs on the workstation. In Claude Desktop 20.12914.0 or later, this credential kind works on a Linux or macOS host through a sign-in kept on the host.

The workstation needs a profile in `~/.aws/config`, under any name, for the AWS account and role in the organization's Claude Desktop configuration. With AWS CLI 2.22 or later, Mei runs this once in a terminal on the host and enters the organization's start URL and SSO region:

```bash
aws configure sso --use-device-code
```

The naming rule differs when the configured credential kind is an AWS profile. The host then needs a profile of the same name as the configured one.